**A Python decorator at the start of a prompt**

Flashcards for a coding bootcamp are generated from the terminal with the Anthropic CLI (`ant`), one term per request. The card for `@dataclass` is a special case, since its text opens with an at sign.

In a stdin body or a structured flag value, `ant` treats a string that starts with `@` as a file reference and replaces it with the contents of the named file. A literal leading `@` is written `\@`, either unquoted or in single quotes:

```sh
ant messages create --model claude-opus-5-6 --max-tokens 1024 \
  --message '{role: user, content: [{type: text, text: \@dataclass explained in one paragraph}]}'
```

In a JSON body the escape is `\\@`. It matters most when a body can hold text the developer does not control, because an unescaped leading `@` makes `ant` send the named local file.